A plugin marketplace stored on disk can be allowed in Claude Code by its absolute path. When the path points straight at a `marketplace.json` file, the entry's type is `file`. When it points at a folder with `.claude-plugin/marketplace.json` inside it, the type is `directory`. In both cases `path` is required, and the entry goes in the managed `strictKnownMarketplaces` setting:

```json
{
  "strictKnownMarketplaces": [
    { "source": "file", "path": "/opt/acme-corp/plugins/marketplace.json" },
    { "source": "directory", "path": "/opt/acme-corp/approved-marketplaces" }
  ]
}
```